**Q: I saw the phrase "parallelization of thinking" in something about Classmethod and Claude Code. What did they mean by it?**

The phrase comes from Classmethod's own description of working with Claude Code: "Parallelization of thinking enables simultaneous progress on multiple projects." In practice, according to Anthropic's customer story about the Japanese cloud integrator, engineers came to handle multiple services concurrently, keeping their focus while managing numerous tasks. This allowed development structures that had previously been impossible at Classmethod's team size. The story presents it as multi-service development by small teams and as a change that goes beyond raw productivity metrics.